`onMicStartSend` in the Zoom plugin's `VirtualMic` example (Windows Video SDK) opens the PCM file in binary mode if one was set, sets the `std::atomic<bool>` flag `m_sending`, and launches a `std::thread` for the send loop. `onMicStopSend` clears the flag, joins the thread and closes the file. The destructor likewise clears the flag and joins the thread.

```cpp
// onMicStartSend
if (!m_audioFile.empty()) {
    m_fileStream.open(m_audioFile, std::ios::binary);
}
m_sending = true;
m_sendThread = std::thread(&VirtualMic::SendLoop, this);

// onMicStopSend
m_sending = false;
if (m_sendThread.joinable()) {
    m_sendThread.join();
}
if (m_fileStream.is_open()) {
    m_fileStream.close();
}
```